**Q: I keep seeing people mention "Claude Community Ambassadors." What is that, exactly?**

Claude Community Ambassadors is a program run by Anthropic for people who build and lead the Claude community in their own city. An Ambassador hosts local events, brings builders together, and works as a partner with Anthropic to shape the future of Claude. Anthropic pitches the program as giving Ambassadors what they need to create a thriving community of builders where they live. The role has a local side, which is organizing gatherings for the people in one city, and a link back to Anthropic, through which the Ambassador's community can influence Claude's direction.